# Retrieving One RBAC Group in the Claude API

The Claude API has a resource called an RBAC Group, where RBAC stands for role-based access control. The operation that fetches a single group is named Get RBAC Group, and it looks the group up by its ID.

Availability comes first. The RBAC Groups API is offered to Claude Enterprise organizations only, and Get RBAC Group is part of that API, so it carries the same limit. The endpoint is also listed in the beta organization section of the Claude API reference.

The request is an HTTP GET on this path:

```
GET /v1/organizations/rbac_groups/{rbac_group_id}
```

The part in braces is the endpoint's only path parameter. `rbac_group_id` is a string, and its value is the ID of the RBAC Group that the caller wants back. Because the ID forms the last segment of the URL, the caller has to know it before making the call.

What comes back is a `BetaRBACGroup` object. In the example 200 response, that object holds seven fields:

- `id`
- `created_at`
- `name`
- `role_ids`
- `source_type`
- `type`
- `updated_at`

The operation therefore fits one specific need. An administrator or a script in a Claude Enterprise organization holds the ID of a group and wants to read that group's record, including its name and the role IDs listed on it.